`interactive_message_actions` and `chat_message.submit` are two webhook event types of the Zoom Chatbot API, each tied to a different user action. The Team Chat webhook events reference in the partner-built Zoom plugin says that `interactive_message_actions` is sent when a user clicks a button. It describes `chat_message.submit` as the event sent when a user submits a form. The plugin is part of Anthropic's knowledge-work-plugins GitHub repository.